`permissionPrompts: 'none'` is an option that version 0.3.259 of the Claude Agent SDK for TypeScript added for sessions with nobody available to answer permission prompts. With it set, those prompts are denied automatically. The option does not disable auto mode's classifier, the permission classifier that auto mode relies on, so a session can use both together.

```ts
{ permissionPrompts: 'none' }
```